**I changed my system prompt two turns ago, got an error, and retried. Shouldn't the retry pass, since it's identical to the request right before it?**

No, because the Claude API never uses your previous request as the baseline. Models with preserved thinking, such as Claude Fable 5.2, record a fingerprint of each thinking block's prefix (`system`, `tools`, and the earlier messages) in the block's `signature`. The prefix check compares what precedes a block in the current request with that block's own record from the moment Claude produced it. Your retry still pairs old blocks with the new system prompt, so they fail again. They stay invalid on every request that sends them for as long as the change is in place.